The fast decision tree of the Zoom plugin's Meeting SDK Web Client View runbook, in Anthropic's knowledge-work-plugins repository, has an entry for the symptom "UI loads but cannot join". It attributes this to a wrong role, ZAK or password field, or to invalid meeting data. The ZAK is the credential that the same runbook lists for host start flows when needed.